A seed company's web editor must pull product pictures from dozens of PDF brochures. His current script draws every page as an image, and it is slow. On image extraction, the pdf skill's reference in Anthropic's anthropics/skills repository says that `pdfimages` is much faster than rendering pages. That poppler-utils tool extracts the images embedded in a PDF:

```bash
pdfimages -all document.pdf images/img
```

The reference also advises using low resolution for previews and high resolution for final output. When the editor does convert whole pages, the poppler-utils tool `pdftoppm` sets the resolution with `-r`, as in this high-resolution conversion of a page range:

```bash
pdftoppm -png -r 600 -f 1 -l 3 document.pdf high_res_pages
```

He would choose a lower `-r` value for the previews he skims and keep the high value for the pictures he publishes.